**How do I check the geographic routing of our Claude API traffic?**

*We use data residency controls and I'd like to confirm, org-wide, which geo our usage was routed to. Does the usage report show that?*

Yes, through the `inference_geo` dimension of `/v1/organizations/usage_report/messages`, the usage endpoint of the legacy Usage and Cost API for Claude Console organizations. Add `group_by[]=inference_geo` to split usage by geo. To keep only one geo, use the plural filter `inference_geos[]`, which accepts `global`, `us` or `not_available`. This request returns `us` usage per model and day:

```bash
curl "https://api.anthropic.com/v1/organizations/usage_report/messages?\
starting_at=2026-02-01T00:00:00Z&\
ending_at=2026-02-08T00:00:00Z&\
inference_geos[]=us&\
group_by[]=model&\
bucket_width=1d" \
  -H "anthropic-version: 2026-10-21" \
  -H "x-api-key: $ANTHROPIC_ADMIN_KEY"
```